**I figured that once the advisor tool is attached, Claude Sonnet 5.5 runs its coding plan past the bigger model on every task. Right?**

No. The advisor tool gives the executor, the model working on the task, a second model to consult, but it doesn't guarantee a consult. On September 24, 2026, Anthropic paired Claude Sonnet 5.5 with a Claude Opus 5.5 advisor and ran one attempt on each of 20 SWE-bench Pro coding problems.

At its default effort, `high`, Claude Sonnet 5.5 consulted the advisor on none of the 20. At `xhigh`, it consulted on only 3 or 4 of them, depending on the system prompt, and each consult came on one of its attempts with the most turns. Twenty single attempts is a small check, so count the consults in your own workload.